**The `/doctor` command in Claude Code**

`/doctor` is a command that you run inside a Claude Code session. It performs an automated check of four areas: your installation, your settings, your extensions, and your context usage. When it has fixes that it can apply, it proposes them and applies them after you confirm. The command suits cases where something is wrong but the category of the problem is unclear.

```
/doctor
```